**I'm building basic create, read, update and delete support for Zoom Calendar events. Which granular OAuth scopes cover that?**

Five scopes cover it, according to the granular scopes reference in the Zoom plugin from Anthropic's knowledge-work-plugins repository. Getting a single event on a calendar uses `calendar:read:event`, and listing the events on a calendar uses `calendar:read:list_events`. Inserting a new event maps to `calendar:write:event`, changing an existing one maps to `calendar:update:event`, and removing one maps to `calendar:delete:event`. Every one of these is also listed with an `:admin` variant, formed by adding the suffix:

```
calendar:read:event:admin
calendar:read:list_events:admin
calendar:write:event:admin
calendar:update:event:admin
calendar:delete:event:admin
```